To save tokens, a home-renovation estimator scales Claude's reasoning allowance to each message: small for "thanks," large for "price a full kitchen remodel." After this tweak ships, the dashboard shows cache hits at zero for the long chats with homeowners on Claude Sonnet 4.6 (`claude-sonnet-4-6`).

The allowance is `budget_tokens`, the fixed budget of extended thinking on the Claude API. That value is part of the cached prompt. Whenever it differs from the value sent earlier, the cached messages miss, so a budget recalculated per message keeps invalidating them.

The fix is to pick one value when the conversation begins, store it with the session, and send it unchanged on every turn:

```json
{
  "thinking": {"type": "enabled", "budget_tokens": 4096}
}
```

Extended thinking is a deprecated setting for earlier models, meant for where adaptive thinking isn't available.